The `sub` claim of a GitHub Actions identity token is the most common GitHub-side source of failed Workload Identity Federation (WIF) exchanges for the Claude API. Its last segment changes with the trigger, taking the form `ref:...`, `environment:...` or `pull_request`, so it may not fit the format that the federation rule matches. When that happens, the attempt's entry in the Claude Console authentication history lists `match_subject_prefix` as the reason.